**Moving a recipe assistant to a newer model**

A developer runs a meal-planning app whose assistant works well on Claude Opus 5.5. She wants to switch to Claude Opus 5.6 (`claude-opus-5-6`) and has blocked out a week to rewrite every prompt from scratch.

The rewrite is unnecessary. Anthropic's guidance for Claude Opus 5.6 is to keep the prompts that already run on Claude Opus 5.5. She should run them on the new model and edit only where she actually sees a documented Opus 5.6 behavior, such as reading more than a search task needs or going over a word limit.

The app also has an old grocery-list prompt written for a model earlier than Opus 5.5. That one needs another step first: she should read the Prompting Claude Opus 5.5 guidance before applying the Opus 5.6 patterns.